Drive-through staff at a burger chain get order-fix suggestions from an agent that the developer runs in fast mode. The day after a model switch that sent only the new ID, the agent's settings read `speed: "standard"`.

Claude Managed Agents (beta) stores `speed` (C#, Go: `Speed`) inside the agent's `model` value, and `"fast"` runs the model in fast mode at premium prices. An update to a new model replaces the whole value, so leaving `speed` out makes it `"standard"`. To keep fast mode on a model that supports it, send the setting again. In Python, where `agent` is the retrieved agent and `new_model_id` holds the new model's ID:

```python
client.beta.agents.update(
    agent.id,
    version=agent.version,
    model={"id": new_model_id, "speed": "fast"},
)
```

If the new model doesn't support a setting in the update, the API returns a 400 error and leaves the agent as it is.